# Questions and Answers: Phases 4 and 5 of earnings-preview-single

The `earnings-preview-single` skill, in the partner-built S&P Global plugin of Anthropic's `anthropics/financial-services` repository, has Claude research one company before writing an earnings preview. These answers cover two of its research phases.

**What does Phase 4 gather?**
Named "News, Estimates & Sector Intelligence", it consists of five queries to Kensho Grounding's `search` tool. They address earnings estimates, analyst ratings, risks, recent news and sector outlook.

**Can one of those searches be dropped?**
No. The skill's instruction is "Do NOT skip any."

**Where do the bull and bear arguments come from?**
Two queries supply them. Thesis summaries for both sides, the price target range and recent upgrades or downgrades come from "[TICKER] analyst ratings price target upgrades downgrades". Bear arguments, key debates and swing factors for the upcoming print come from "[TICKER] risks bear case concerns investors".

**Which reported figures does Phase 5 collect?**
Phase 5, Financial Data Collection, covers six line items over the last 8 quarters: `revenue`, `gross_profit`, `operating_income`, `ebitda`, `net_income` and `diluted_eps`. Each is fetched through `get_financial_line_item_from_identifiers` with `period_type="quarterly"` and `num_periods=8`.

**How are those figures stored?**
As soon as a call returns, its values are appended to `/tmp/earnings-preview/financials.csv` under this header:

```
ticker,period,line_item,value,source
```

Numbers stay as the tool returned them, with no rounding or conversion yet. The `source` field records the exact MCP function call and its parameters.

**Does Phase 5 compute gross margin or revenue growth?**
It does not. Claude is told to write raw data only, and margins and growth rates are left for Phase 6.